The scvi-tools skill in Anthropic's Bio-Research plugin begins data preparation by loading an AnnData file and inspecting `adata.X`, because scvi-tools needs integer counts. Its data preparation reference prints the shape, the dtype, whether the stored values are integers, and the minimum and maximum:

```python
import scanpy as sc
import numpy as np

adata = sc.read_h5ad("data.h5ad")
print(f"Shape: {adata.shape}")
print(f"X dtype: {adata.X.dtype}")
print(f"X contains integers: {np.allclose(adata.X.data, adata.X.data.astype(int))}")
print(f"X min: {adata.X.min()}, max: {adata.X.max()}")
```